Anthropic.Vertex is the Vertex AI provider package of the Anthropic C# SDK. Its name uses only the word Vertex, without the AI suffix of the platform name. The package sits in the anthropics/anthropic-sdk-csharp workspace, where it maintains its own changelog of release notes and version history. Anthropic.Vertex should not be confused with Anthropic.GoogleCloud, a separate package that is the Google Cloud provider.